A design operations lead hears from a teammate that a shared mockup link used to allow edits and now only opens for viewing. She wants to know how the link was set before someone changed it.

The Compliance API activity feed records link-sharing changes to Claude Design projects as `design_project_sharing_updated`:

```
GET /v1/compliance/activities?activity_types[]=design_project_sharing_updated
```

Two optional fields, either of which can be null, hold the earlier state. `previous_link_permission` is what people opening the project through its link could do before the change, and `previous_scope` is who the link was set to work for. She compares them with `new_link_permission` and `new_scope`.

`previous_scope` is only the project's stored setting. Organization-level settings can further restrict who the link actually admitted, and changes to those settings are not project events. The field may also show the legacy value "public".